`BetaRefusalFallbackMiddleware`, imported from `anthropic` alongside `Anthropic`, takes a list of fallback models and goes in the client's `middleware` argument. That turns on client-side fallback (beta) in the Claude Python SDK, so refused requests are retried on the listed models. Requests then go through `client.beta.messages.create`, and `response.model` shows which model served them.

```python
from anthropic import Anthropic, BetaRefusalFallbackMiddleware

client = Anthropic(
    middleware=[
        BetaRefusalFallbackMiddleware([{"model": "claude-opus-4-8"}]),
    ],
)

response = client.beta.messages.create(
    model="claude-opus-5-5",
    max_tokens=1024,
    messages=[{"role": "user", "content": "How do I prevent buffer overflows in C?"}],
)
print("Served by", response.model)
```